# Review comments on a change to `CLAUDE.md` for Claude Code

A developer using Claude Code found that Claude had edited a generated client, even though `CLAUDE.md`, the file of written instructions that Claude reads, already said not to. The proposed change:

```diff
- Never edit the generated client in src/gen/
+ IMPORTANT: NEVER, under ANY circumstances, edit the generated client in src/gen/
```

**Comment 1.** This is the third round of added emphasis on this line, and Claude still missed it. That pattern is the sign that the line belongs in a hook. Capital letters do not change who makes the decision.

**Comment 2.** As a line in `CLAUDE.md` or in a prompt, this rule gets followed nearly every time. On any given turn, though, following it remains Claude's call. When something must never happen in a repository, or a step must never be skipped, a prompt alone cannot guarantee it, and the rule has to be enforced through configuration.

**Comment 3.** A hook is a deterministic instruction: we configure it and Claude Code, the harness, applies it instead of leaving it to the model. Deny rules and managed settings work the same way. Deterministic controls are meant for rules we don't want left to Claude's judgment, and those are usually specific to one project, like this one. Our rule to always run the license-header script after creating a file is in the same category and should move too.

**Comment 4.** The reverse check is worth doing in the same change. Any hook we have for something that is only a preference should be deleted so that Claude can decide.